**Start again: what leaves the request and the screen**

Start again, one of the no-token recovery options in the Resumable Messages beta on Claude Platform, restarts a turn that didn't finish. The request carries no resumption token and none of the blocks from that turn. The application also removes that turn's output from its display. One condition adds a step: when the context window is full, shorten the conversation and then start again.